**Questions about Security posture records after people and organizations are gone**

On the Security posture page in claude.ai, a person can attest to a control, which means recording a statement of how a Claude Enterprise organization stands on a recommended setting. The Compliance API exposes these statements through the Activity Feed and through the Security posture results endpoint.

*An administrator left last year. Can her attestations still be traced to her?*
Yes. Every attestation activity caused by a person holds four details: the user ID, the email address as it was then, and the IP address and user agent of the request. Leaving the organization does not hide them, and neither does deletion of the account.

*Which keys can read those details?*
Any key that covers the organization and has either `read:compliance_activities` or `read:org_audit`.

*What happens when the organization itself is deleted?*
Its attestation activities remain in the Activity Feed, where activities are kept for 6 years. The keys belonging to the deleted organization no longer work, so they cannot be used to fetch those activities.

*Does the results endpoint name people too?*
It can. The `attested_by` field carries the attester's user ID where the endpoint returns that field. Reading it takes `read:org_audit`, or the pair `read:compliance_org_data` and `read:compliance_user_data`.

*Our key is new. Does it show only new attestations in `attested_by`?*
No. It also reveals who made attestations before you had access.

*Are comments readable the same way?*
No. Anthropic stores a control's latest attestation along with any comment saved with it, but neither the feed nor the endpoint returns comments, and an activity gives no sign that a comment exists.